**What `/doctor` checks: installation, extensions, permissions**

Claude Code's `/doctor` setup checkup includes these areas:

- **Installation health**: duplicate or leftover installs, `PATH` problems, unparseable settings files, and whether a newer version is available on your release channel.
- **Extensions**: unused skills, MCP servers and plugins compared with their context cost, plus slow hooks.
- **Permissions**: an offer to make auto mode your default permission mode and to pre-approve read-only commands that keep getting denied.

Claude asks for confirmation before changing anything.